After a move from Claude Enterprise to Claude Desktop on a third-party provider (Claude Desktop on 3P), users see an unfamiliar sign-in screen and are asked to sign in again from time to time. If the organization uses the Enterprise Admin Console, the sequence is work email first, then a restart, then the provider's sign-in. Authenticating within the app through Microsoft Entra ID, AWS IAM Identity Center, or Google or Workforce Identity is what's called per-user sign-in.